Built-in safeguards and user-in-the-loop controls are not what Anthropic's computer-use-best-practices quickstart offers, since that project in anthropics/claude-quickstarts is a teaching scaffold for instructional purposes. Someone who needs computer-use functionality with those protections is directed elsewhere by the caution block at the top of the project's README. The product it names for that need is Cowork, linked at https://claude.ai/downloads.